**Enabling Claude across a Slack workspace with Terraform**

*Q: Our org owner connected Slack to Claude Tag. Do I really need one Terraform resource per channel to get Claude on everywhere?*

A workspace resource covers it. In Anthropic's Terraform provider, `anthropic_beta_claude_tag_slack_workspace` manages the settings of a Slack workspace that's already set up, like the one your owner connected. Give it these settings:

```hcl
settings = {
  enabled = true
}
```

Claude is then on in every channel that doesn't set its own value. Channels with their own value keep it.

Before the first apply, write each workspace setting you want to keep or import the workspace, since omitted stored settings are cleared and can't be restored. The underlying Claude Tag API is in beta, for Claude Enterprise organizations only.